**Reads and searches redirected without warning on older releases**

Swapping a symlink after Claude Code had approved a path could once divert a read or search elsewhere silently, because only file writes got a second check of the path's resolution. The path refusals available then were limited to the parent-directory, through-symlink and symlinked-directory write refusals. This describes Claude Code before v2.1.251; from that version, reads and searches are re-checked too.